A quick check of whether an inbound deal fits a fund's investment criteria is the task that one command in the private-equity plugin of anthropics/financial-services, Anthropic's GitHub repository for financial-services workflows, gives to Claude. To carry it out, Claude is told first to load the `deal-screening` skill and then to evaluate the deal against those criteria. The slash command that issues this instruction is `screen-deal`. According to the repository's README, nothing in it constitutes investment advice, and every output is staged for human sign-off.